**Furniture store assistant. The listings still come from our catalog, and we only add whatever Claude wants to say above them. Same classification as before?**

No, that addition changes it. Claude Platform labels an offering promptable or non-promptable according to what end customers can do and get back. A shopping assistant that returns catalog listings is non-promptable, because its output is limited to matches from your catalog, even though shoppers describe what they want in their own words. Once it returns Claude's unrestricted replies alongside those listings, it is promptable. Keeping the catalog results on screen doesn't offset the unrestricted text. To remain non-promptable, the assistant has to keep returning catalog listings without those replies.